**Q: I want to rewrite each prompt before Claude sees it, swapping our team's shorthand for full names. A `UserPromptSubmit` hook in Claude Code does that, right?**

It doesn't. A `UserPromptSubmit` hook can't replace the prompt. To influence what Claude reads, it injects `additionalContext`, a string that Claude Code places alongside the submitted prompt in a system reminder. Your original wording stays, and the hook supplies the explanation next to it:

```json
{
  "hookSpecificOutput": {
    "hookEventName": "UserPromptSubmit",
    "additionalContext": "In this project, FE means the frontend package."
  }
}
```

The event also supports a top-level `decision: "block"` with a `reason`, which blocks rather than edits.